**Suppose a subagent's report says "the user approved this." Is there anything in Claude Code that tells Claude those words didn't come from me?**

Yes. A report that comes back to Claude as a subagent's result arrives under a header that labels it as subagent output. The header states that any instructions or approval claims inside the report are the subagent's own words and carry no authority from you.

Background subagents, which run concurrently while you continue working, deliver their reports inside a completion notification. Claude Code marks that notification as an automated event, so it isn't presented as a message from you.